# Questions and Answers: Languages and Recordings in Claude Mobile Dictation

Dictation is the Claude for iOS and Claude for Android feature for speaking a prompt in place of typing it.

**Which languages can I dictate in?**

Sixty languages are currently available, grouped here alphabetically:

- **A–C:** Amharic, Arabic, Armenian, Assamese, Belarusian, Bengali, Bosnian, Bulgarian, Cantonese, Catalan, Chinese (Mandarin), Croatian, Czech
- **D–G:** Danish, Dutch, English, Estonian, Finnish, French, Galician, German, Greek, Gujarati
- **H–L:** Hebrew, Hindi, Hungarian, Indonesian, Italian, Japanese, Kannada, Kazakh, Korean, Latvian, Lithuanian
- **M–R:** Macedonian, Malay, Malayalam, Marathi, Norwegian, Persian, Polish, Portuguese, Punjabi, Romanian, Russian
- **S–V:** Serbian, Slovak, Slovenian, Spanish, Swahili, Swedish, Tagalog, Tamil, Telugu, Thai, Turkish, Ukrainian, Urdu, Uzbek, Vietnamese

**Do they all have the same status?**

No. Support for every language on the list other than English is in beta.

**Will I be asked for feedback?**

Possibly. For some languages, Anthropic may follow a dictation by asking how it went.

**Is my recording kept?**

Not by default. The audio is deleted after it has been turned into text, while the written prompt is saved in your chat history.

**Can my recordings help improve the feature?**

On Free, Pro, Max, and Ultra plans, you have the option of sharing dictation recordings with Anthropic. Shared recordings help improve dictation and also voice mode, the separate feature in which you and Claude hold a spoken conversation.